A developer switches to an access token for Admin API sensitive actions (requests that can change access, weaken protections or move data in a Claude Console organization) and still gets a 403. A leftover `ANTHROPIC_API_KEY` explains it: given both credentials, the SDK and the `ant` CLI pick the key. Unsetting the variable lets the token go out. The sign of this problem is `api_key_sensitive_actions_disabled` in the response's `error.details.error_code`.